Who polls and who manages a task's life are separate duties in SEP-1686, the Model Context Protocol (MCP) Tasks proposal created on 2025-10-20. The party sending a request (the requestor) adds the task to it and then polls for the outcome. The party receiving the request (the receiver) decides which requests, if any, can run as tasks and oversees each task's lifecycle. The proposal labels this design application-driven. It applies to the experimental tasks feature as shipped in the `2025-11-25` specification; the draft specification relocates tasks to the `io.modelcontextprotocol/tasks` extension.